**Default permission mode in Claude Code Action**

Claude Code Action starts sessions in auto permission mode by default, with the logic in `src/modes/permission-mode.ts`. The default does not apply with `allowed_non_write_users`, `allowed_bots`, a custom `ANTHROPIC_BASE_URL`, or `path_to_claude_code_executable`. It also does not apply with a `settings` input that sets a base URL, sets another mode, or is a file path. Workflows inside anthropics/claude-code-action still pass `--permission-mode auto` explicitly, so that the repository's workflow hardening check can see the flag and a change to the default can't weaken them.